**I want to pause a Claude plugin for a while without deleting it, but I can't see an off switch on its page. Am I missing something?**

Usually you open the plugin from your plugins list in claude.ai or the Claude desktop app and turn off its toggle. When the page has no toggle, turn the plugin off from its menu instead.

The menu route has an exception. On a page without a toggle, a plugin you added yourself from a marketplace or the directory can't be switched off from the menu. Remove it, then add it again once you want it back.

To re-enable a plugin you turned off, open it and turn it on again. On Team and Enterprise plans, a plugin your organization marks as required can't be turned off.